Why does a Python service that tags photos' captions for a museum archive mint a temporary token from its AWS credentials, only to spend that token two lines later in the same process? During code review, nobody can name a reason.

On Claude Platform on AWS, such a token is a short-term API key, and it is meant for setups where the process calling the API is separate from the process holding AWS credentials. A process that can generate the token locally already has credentials for SigV4, the AWS request-signing method, and SigV4 is usually the simpler choice. The museum's service can drop the token step:

```python
from anthropic import AnthropicAWS

client = AnthropicAWS(aws_region="us-west-2")
```

With no credentials passed in and `ANTHROPIC_AWS_API_KEY` unset, this beta client signs with SigV4 using the default AWS credential provider chain. It reads the workspace ID from `ANTHROPIC_AWS_WORKSPACE_ID`.